Roughly 100-200ms of extra latency per query, varying with how many candidates are scored, buys a drop in retrieval failures from 7.66% to about 5%, by the estimate in the Claude Cookbook's contextual retrieval guide of September 13, 2024. Expressed as Pass@10 (the correct chunk appearing among the top 10 results), the expected move is from 92.34% for contextual embeddings by themselves to around 95%, a 2-3% gain the guide calls modest but meaningful. The technique behind this trade is reranking.